**I heard GitHub and Asana both had speakers at Code with Claude San Francisco. Is that true?**

That's correct. Code with Claude San Francisco, held on May 6, 2026, featured speakers from both companies. Mario Rodriguez of GitHub presented "Caching, harnesses, and advisors: Building on Claude at GitHub scale" together with Brad Abrams of Anthropic. Asana was represented by Arnab Bose, whose talk was titled "Building with Claude Managed Agents and Asana AI teammates." Bose is the only speaker listed for the Asana talk, while the GitHub talk paired a GitHub speaker with one from Anthropic. Both sessions are among the event's recordings.